A media group runs three child organizations under one parent on Claude Platform, one per publication. A developer plans a single verification job that reads the child IDs out of Compliance API responses and loops over them with one shared state file.

Both shortcuts need to go. `axt-verify`, Anthropic's verifier for the Access Transparency transparency log (beta), derives the log's origin, its fixed name `axt.anthropic.com/<your organization UUID>`, from the UUID passed with `--org`. It rejects any signed checkpoint whose origin line differs. With a parent-organization key, run one copy per child organization, each with its own `--org` and `--state` file.

Each UUID comes from the Claude Console, not from the API responses being verified. Switch to the child organization in the account menu at the bottom of the sidebar and open `platform.claude.com/settings/organization`, or look in the parent organization's list of organizations in the Console.